# A tour of Claude Code 2.1.346 by where the session runs

Some changes in Claude Code 2.1.346 appear only in a particular environment.

In **cloud sessions**, the improvement concerns blocked sites. If the user's network settings block one, Claude can now turn to an allowed official source that offers the same thing, or ask the user to allow the site.

On **Bedrock in AWS GovCloud**, long file writes are displayed while they are being made. The condition is that `ANTHROPIC_BEDROCK_BASE_URL` names the GovCloud host, and `CLAUDE_CODE_ENABLE_FINE_GRAINED_TOOL_STREAMING=0` switches the behavior off.

On a **self-hosted runner**, operators get more notice and more measurements. From 30 days before the environment secret expires, a warning is written to the log each day, and a metric holds the expiry time. The time that sessions spent waiting for a runner is published on each runner's `/metrics` as `claude_code_self_hosted_runner_session_queue_wait_seconds`. When git has no credentials and a session therefore can't start, a log line says what to do.

In **VS Code**, MCP servers, which supply tools to Claude, can now ask the user to open a link such as a sign-in page. A turn cut short by a window reload carries on in the mode in which it was sent, where it formerly continued in Manual. The usage bars were aligned with claude.ai and warn at the same percentages. Chats also open more quickly when git is slow to start.